**Q: We pinned `ANTHROPIC_BASE_URL` in the `env` block of our server-managed settings, but Claude Code refuses the session on machines that have a local `allowedProviders` list. Why doesn't our pin count?**

Whether an `env` block counts as a pin, which is an endpoint value that a session must match, depends on where the `allowedProviders` list is set. When an administrator source on the machine sets a list, through an MDM policy or a managed settings file, only the `env` blocks of the machine's own administrator sources count. That is your situation, so the value has to be in the machine's own managed `env`. When only server-managed settings set a list, an `env` value in those server-managed settings counts too. The `allowedProviders` setting requires Claude Code v2.1.285 or later.